Enrollment season is coming, and the team behind a language-learning app wants more copies of the pod that connects Claude to its lesson server. They also want next month's small edits to run the same software version as today's.

For an MCP tunnel on Claude Platform (research preview) deployed with the Anthropic Helm chart, routine changes such as replica count, routes, or NetworkPolicy settings follow one pattern. Edit `values.yaml`, then upgrade the release:

```bash
helm upgrade mcp-tunnel \
  oci://us-docker.pkg.dev/anthropic-public-registry/charts/mcp-tunnel \
  --version 2.1.0 \
  -n mcp-tunnel \
  -f values.yaml
```

Include `--version` on every `helm upgrade`. Without it, Helm may pull a newer chart than the team intended. Keep `values.yaml` complete as well, and avoid `--reuse-values`, since Helm's deep-merge behavior can silently fail to remove routes that were deleted.